**When a pull request can influence its own scan**

Content inside a pull request, whether text or code, can do three things to an automated review: steer the scan, get it to run that code, and make use of the credential held by the job. Anthropic names these risks for the beta pull request review of the Claude Security plugin for Claude Code. Its instruction follows from them: turn the feature on only in repositories where you trust every person with the ability to push.